After shipping new authorization code for a freight-tracking service, a developer adds the service's connector from the Connectors Directory in Claude. He expects an offer to sign up with his Claude account, sees none, and starts hunting for a bug in his server.

The missing offer may not be a bug at all. In connector sign-up, part of the beta for signing in with Claude, new users see a dialog box with **Continue with Claude** when they add a connector from the Connectors Directory or a chat suggestion. That dialog box stays off for a listing until the developer tests it and asks Anthropic to turn it on. Deploying the code doesn't switch it on.

In the meantime, he can check the flow on a test server by connecting it as a custom connector and adding `&idp_hint=claude` to the authorization endpoint's URL.